Three test cases help harden the request parser of an AI security server for Inference hooks (Claude Enterprise only): a body where the extension map is missing, one where it is `{}`, and one where it holds unfamiliar string keys with string values. All three should still produce a verdict, and no policy should depend on the map's contents. The empty form is what arrives at present. The reserved field in question is `metadata`.